Copying a mail password with an apostrophe into a config file makes the developer of a dog-walking scheduler nervous. The value is `rex's-leash8`, and her self-hosted Claude Managed Agents server runs on Docker Compose.

The server takes its SMTP password from `CMA_MAIL__PASSWORD`, which on Docker Compose is a line in `.env` with the value in single quotes. The basic form is `CMA_MAIL__PASSWORD='your-password'`. A single quote inside the password is written as `\'`, so her line reads:

```text
CMA_MAIL__PASSWORD='rex\'s-leash8'
```

Two kinds of password can't be used at all: one with a backslash at the end, and one with a backslash right before a single quote. If the mail provider had issued either, she would need a different password. After saving `.env`, she restarts the server.